Credential and domain entry updates count as additions under the restricted-change rules of the Claude Tag API (beta, Claude Enterprise organizations only). For a Claude organization that can't add items to a Bundle, updating an existing credential or domain entry gets the response of a request that adds, even if the update narrows access or blocks it. Deleting the credential or domain entry is not prevented by these restrictions, with one caveat: an organization that uses a customer-managed encryption key (CMEK) can get a `403`.